**Eligible for Claude Opus 5.6, but planning to add Claude Fable 5**

A company that keeps zero retention and has been found eligible for Claude Opus 5.6 can't assume that Claude Fable 5 will work the same way. Claude Fable and Claude Mythos versions 5, 5.1 and 5.2 stay unavailable under that arrangement until Anthropic expressly authorizes them, while Claude Opus 5.6 turns on the organization's eligibility. All of them are Covered Models, which otherwise require 30-day data retention. The arrangement with these model-specific rules is legacy zero data retention, or Legacy ZDR.